An agency designer, Keiko, maintains client sites written in several frameworks: one in Astro, one in Vue, and a third in SvelteKit. She has added a plugin to Claude for AWS hosting and is unsure how to phrase a request so that it matches what the plugin is meant for.

Her plugin is AWS Amplify from the Claude marketplace, and it includes a skill called `aws-amplify`. The skill's description lists triggers, the kinds of request it is described as responding to. Two of them are plain phrases: "deploy to AWS" and "host my app or site on AWS". The trigger list also names React, Next.js, Nuxt, Astro, SvelteKit, Vue and Vite.

All three of Keiko's frameworks appear there. A request in everyday wording, such as asking to deploy her Astro site to AWS, uses both a listed phrase and a listed framework.